A recipe-suggestion app prints the first piece of each Messages API reply with `response.content[0].text`. Since the move to Claude Sonnet 5.6, the app breaks on some requests and works on others.

The code assumes that text always comes first. Any response from Claude Sonnet 5.6 can open with `thinking` blocks, the content blocks that the model's thinking produces. When one occupies the first position, `content[0].text` no longer points at the answer.

The fix is to pick blocks by their `type` field and ignore their position. With the Python SDK:

```python
response = client.messages.create(
    model="claude-sonnet-5-6",
    max_tokens=4096,
    messages=[{"role": "user", "content": "Suggest a dinner using leeks"}],
    output_config={"effort": "medium"},
)

for block in response.content:
    if block.type == "text":
        print(block.text)
```

Omitting `thinking`, as this request does, still runs with thinking on Claude Sonnet 5.6, so the check is needed here too.